**Q: Is it right that engineers at Brex see themselves more as reviewers than as authors when they work with Claude Code?**

Yes, that is how Hércules Gimenes, Software Engineering Lead on Brex's Product AI team, described it. "Claude Code offers a mindset shift," he said. "Instead of being in the driver's seat, you're the reviewer of the changes that Claude introduces. You're guiding the vision and direction." Claude Code is Anthropic's agentic coding solution. According to Anthropic's October 2025 article on Brex, this shift redefined what "writing code" means at the company: its engineers came to focus on architecture and problem-solving rather than spending time on implementation details.